**Q: We launched our Claude connector with customer-entered OAuth credentials and now want to drop that step. I'm worried about what this does to existing customers. Does the form disappear for everyone at once?**

It doesn't. When a connector that uses `custom_connection`, the type that asks each customer for an OAuth client at connection time, stops asking for credentials, two things carry over.

Connections already made with user-entered credentials keep using those credentials. An organization also keeps the form until no one in it still has the connector. As long as one person in a customer's organization has your connector, that organization continues to have the credentials form.